At least 2 users have to be sending/receiving video for a video quality check in the Zoom Meeting SDK for Windows. With that condition met, an app can read how well the local user's outgoing video is doing by passing `true`, or how well the incoming video is doing by passing `false`. Either call yields a `ConnectionQuality` level. The method, shown in the Zoom plugin's Service Quality Monitoring example, is `meetingService->GetVideoConnQuality`.

```cpp
ConnectionQuality receivedQuality = meetingService->GetVideoConnQuality(false);
std::cout << "Received video quality: " << receivedQuality << std::endl;
```